**Can Claude handle tickets in the Chatbase help desk, or only look at them?**

Claude can act on them through the Chatbase MCP server, the official connector in the Claude marketplace. For help desk ticketing, Claude can search tickets, read them, create new ones and update existing ones. It can reply to customers and add internal notes, and it can check teams and statuses. What it is allowed to do depends on the permissions you choose per resource when you connect, and a read-only setup is supported if you only want Claude to look. Ticket tools include `chatbase_list_tickets`, `chatbase_create_ticket_message` and `chatbase_update_ticket`.